In a warehouse stock reconciliation agent, the developer inserts "be exhaustive from here on" as a system entry just before the clerk's newest question, reasoning that instructions come first. That order breaks a Claude API placement rule: a mid-conversation system message (an entry with `"role": "system"` inside `messages`) must follow a user turn.

The `ModeAgent.turn` method in Anthropic's Python orchestration mode example, which runs `claude-opus-5-6`, puts the user message first:

```python
self.messages.append({"role": "user", "content": user_input})
self.messages.extend(self._due_system_messages())
```

`_due_system_messages()` returns whichever notices are owed on this turn: the exit notice, the full mode text, or the short refresher. The ordering has a second benefit, since all the cached bytes ahead of the system message stay untouched. Confirm that your model and platform support mid-conversation system messages before relying on them.